**Our script has a group's plain UUID, not the prefixed id. Will that work for filtering artifact activity? And what about someone who left the group at lunchtime?**

The plain UUID works. On the Claude API's Get Artifact Activity endpoint (`GET /v1/organizations/analytics/artifacts`), the `rbac_group_id` filter accepts either a bare group UUID or the tagged id that starts with `rbac_group_`, which is the form emitted in responses and by the spend-limits API. Pass it as `filter[]=rbac_group_id:{id}`.

The person who left at midday still matches. The endpoint uses time-of-usage attribution, meaning the filter matches users who held the RBAC group at any point during the UTC day being reported.